**Q: In the tunnel client config for my Claude Enterprise MCP tunnel (Docker Compose), I should swap `${TUNNEL_ID}` for my real `tnl_01...` value, right?**

No, leave `${TUNNEL_ID}` exactly as written. The real ID goes in the deployment's `.env` file, and the Compose file passes it to the `tunnel-client` service as an environment variable. This is the reference client config, created from the deployment directory:

```bash
cat > config/tunnel-client.yaml <<'EOF'
relay:
  tunnel_id: ${TUNNEL_ID}
  token_file: /etc/tunnel-client/connect-token
proxy:
  url: http://mcp-proxy:8080
  allow_non_loopback: true
drain_timeout: 60s
servers:
  - name: docs
  - name: search
EOF

chmod 644 config/*.yaml
```

The part to edit is `servers`: write one `- name:` entry for each route to your internal servers. The `chmod 644` command covers both this file and the proxy config, `config/mcp-proxy.yaml`.